Information on one topic can be scattered over several pages of a Notion workspace. Searching that workspace, combining the findings from multiple pages and writing them up as comprehensive research documentation is the task of one skill in the Claude marketplace's Notion Memory plugin, according to its listing. The output is stored as new pages in Notion, and the skill responsible is notion-research-documentation.